**Tool call routing in MCP applications**

Tool call routing is the job that an AI application performs in the Model Context Protocol (MCP) once the language model decides, during a conversation, to use a tool. The application intercepts the model's tool call, routes it to the appropriate MCP server (a program that provides context and tools), executes it, and returns the results to the LLM as part of the conversation flow. Through this sequence, the LLM can access real-time data and perform actions in the external world.